**Three decisions at most for the morning**

No more than three decisions are put in front of the reader of a morning-plant-pulse short Operations page. An export failure takes priority. Next in line is the machine decision for whichever asset has the worst downtime month to date, followed by a customer quality hold. Remaining items are ranked by what is at stake. Fixes that are still waiting get a single line underneath, with a link to the full page. The Claude for Manufacturing plugin heads this block "Today's decisions".